Tomás is a freelance developer writing his first tool that manages MCP tunnels for a client. He has no older code to preserve, and before writing any requests he wants to know three things: which path to call, which header to send, and what credential to ask the client's administrator for.

For a new integration, the answer is `/v1/tunnels` on the Claude API. The feature is in beta, so each request carries this header:

```
anthropic-beta: mcp-tunnels-2026-06-22
```

The credential is a WIF token, and it must carry the scope (the permission attached to the token) named `workspace:manage_tunnels`. That is the exact name Tomás should give the administrator.

He may come across examples that call `/v1/organizations/tunnels/{tunnel_id}` on the Admin API with `mcp-tunnels-2026-05-19` and `org:manage_tunnels`. That endpoint is deprecated and will be removed after a migration window, so he should not start from it.